**Q: Can Anthropic's usage analytics show fast vs. normal inference? The `speed` field is null in every row I get back.**

It's null because you haven't grouped by it. The beta endpoint `GET /v1/organizations/analytics/usage` in the Claude API fills `group.speed` only when `speed` is one of the `group_by[]` dimensions. Once it is, the field reports the inference speed mode of the row's usage, which is either `fast` or `standard`.

```bash
curl -G https://api.anthropic.com/v1/organizations/analytics/usage \
    -H 'anthropic-version: 2026-10-21' \
    -H 'anthropic-beta: analytics-usage-cost-2026-08-24' \
    -H "Authorization: Bearer $ANTHROPIC_API_KEY" \
    -d 'starting_at=2026-09-01T00:00:00Z' \
    -d 'group_by[]=speed'
```

A row is returned for each speed mode that has usage in the range. The key must have the `read:analytics` scope or be an Admin API key.